# How to find the methods that a Zoom Windows Meeting SDK listener must implement

A listener is a C++ class that derives from one of the Zoom Meeting SDK's interface classes. According to the Windows Meeting SDK guide in the Zoom plugin for Claude (Anthropic's knowledge-work-plugins repository), a listener must supply all of the interface's pure virtual methods, the ones declared with `= 0`, even those specific to one platform. A single omission leads to an abstract class error at compile time. The guide describes three ways to get the list.

**1. Search the headers with grep.** This command prints the lines containing `= 0` across the SDK's header files:

```bash
grep "= 0" SDK/x64/h/*.h
```

To narrow the search to one interface, name its header:

```bash
grep "= 0" SDK/x64/h/auth_service_interface.h
grep "= 0" SDK/x64/h/meeting_service_interface.h
```

**2. Let the compiler report the gap.** When a method has been forgotten, the build fails with error C2259, "cannot instantiate abstract class". The notes beneath that error identify the absent method by name, list its parameter types and point to where the header declares it. In the guide's example, the notes name `IAuthServiceEvent::onNotificationServiceStatus`, with types `SDKNotificationServiceStatus` and `SDKNotificationServiceError`, at line 256 of `auth_service_interface.h`.

**3. Read the header yourself.** Open the interface's header file and note each method marked `= 0`. A declaration such as the following is required:

```cpp
virtual void onLogout() = 0;
```